Before connecting his gym log to an assistant, a bus mechanic called Tomasz asks a practical question: what can Claude actually look up in his account? He uses Hevy, a mobile app for tracking gym workouts, and wants to see the list.

The Hevy plugin for Claude names its tools, which are the functions it gives Claude. Five of them are named for getting or searching information:

- `get_user_preferences`
- `get_user_workouts`
- `get_user_routines`
- `get_hevy_routine_folders`
- `search_hevy_exercises`

Going by those names, four fetch a user's preferences, workouts, routines and routine folders, and one searches Hevy's exercises. Tomasz finds the full list on the Hevy page of the Claude marketplace, which also says that Claude can analyse a user's workout history for personalised feedback.